**Do I need a second bucket for Transcripts and Safety Cases, or can I reuse the one holding sealed data? I already saved the workspace settings on Claude Platform.**

Reuse is possible, and having saved already is no obstacle. With Enterprise Frontier Safeguards (beta) on Claude Platform, the bucket under **Sealed Safety Data storage** can also be selected for **Safety Case and Transcript storage**, either at the first save or later.

Each storage provider has a condition. An Amazon S3 bucket must be able to receive Transcripts and Safety Cases. With Google Cloud Storage, the Data retention page must show the **Safety Case and Transcript storage** setting.